**Does Claude charge image tokens by pixel or by file size? I'd like to compute it in code before sending.**

Neither: the unit is a patch. Claude divides an image into 28×28-pixel blocks called visual tokens, and the cost is `⌈width / 28⌉ × ⌈height / 28⌉`, with each side rounded up. In Python:

```python
import math

def visual_tokens(width, height):
    return math.ceil(width / 28) * math.ceil(height / 28)

print(visual_tokens(200, 200))    # 64
print(visual_tokens(1000, 1000))  # 1296
print(visual_tokens(1092, 1092))  # 1521
```

Those three sizes pass through unresized on both the standard and the high-resolution tier, so their counts are the same on either. An image beyond a model's limits is downscaled by default, and the formula then applies to the reduced dimensions.